The newest refresh token, or the access token that arrived with it, is what ends a sign-in connection in signing in with Claude (beta). A sign-in connection is created between a person and an app when the sign-in includes `offline_access`. Sending an older token in the revocation request doesn't work: if the token predates the person's latest sign-in with `offline_access`, the connection remains in place.